A Mac on macOS 12 or 13 meets the minimum for opening Claude from any app through Claude Desktop, but it cannot dictate messages, because speaking to Claude this way starts at macOS 14. On any supported version, the shortcuts depend on the Claude Desktop app being installed and running, whether in front or in the background. These are the system requirements for quick entry.